**A user's uploaded plugin works in one tab of Claude Desktop but not the others. We're on 3P. Is it supposed to be limited like that?**

An uploaded plugin in Claude Desktop on third-party (3P) is meant to load in tasks, chats, scheduled tasks and Code sessions. Two things can explain a gap. First, wherever your organization's plugin of the same name loads, the uploaded one doesn't, so compare its name with the plugins you provide. Second, a plugin uploaded with an earlier version of Claude Desktop may load in only one tab. The fix for that case is to have the user upload the plugin again.